**How do I prepare two different Ruby apps for Claude tracing?**

*The older app already has `anthropic` in its `Gemfile`. The new one has nothing yet, and neither uses OpenTelemetry.*

The Anthropic Ruby SDK command depends on the `Gemfile`. For the older app, which lists the gem already, update it:

```bash
bundle update anthropic
```

For the new app, whose `Gemfile` doesn't list it, add it:

```bash
bundle add anthropic
```

Both apps then need the OpenTelemetry SDK with a console exporter for printing spans, since neither uses it yet:

```bash
bundle add opentelemetry-sdk
```

That last command is only for Ruby applications that don't use the OpenTelemetry SDK. One that has it already just adds or updates the `anthropic` gem.